In Claude for Manufacturing's `adapt-prior-model.md`, once the changed parameters are applied to the new CAD document, Claude confirms the model regenerated with no failed feature. A failure is reported with the feature that failed and the reason. For `design-space-explore`, that row is marked `regeneration_failed` and the batch goes on. For `rfq-to-quote` path B, the quote line falls back to C2, meaning it is built from the drawing in a fresh document. The read-back that follows covers bodies, bounding box, volume and whatever else the caller records, and path B checks each changed dimension against its drawing value.